**From Claude's response to a running function**

Kenji, a hobbyist automating texts for his tutoring business, gets a response object back from the Claude API and prints it. Claude clearly asked for a tool, yet no message was sent, because his own code has to run the function.

The SMS chatbot in the Claude Cookbook notebook "Tool choice" (published May 15, 2024) dispatches calls this way with the Anthropic Python SDK:

```python
if response.stop_reason == "tool_use":
    last_content_block = response.content[-1]
    if last_content_block.type == "tool_use":
        tool_name = last_content_block.name
        tool_inputs = last_content_block.input
        if tool_name == "send_text_to_user":
            send_text_to_user(tool_inputs["text"])
        elif tool_name == "get_customer_info":
            print(get_customer_info(tool_inputs["username"]))
        else:
            print("Oh dear, that tool doesn't exist!")
```

It checks the stop reason, takes the last content block, confirms its type, and matches `.name` to a function, passing arguments from the `.input` dictionary. The final branch handles unknown tool names. Claude Haiku 5.5 (`claude-haiku-5-5`), the model used, may return thinking blocks before the `tool_use` block, so blocks should be read by type rather than position.